**Session budget enforcement acts before each model request**

The session budget in Claude Managed Agents (beta) is enforced between model requests and never in the middle of one. Before each request, the platform looks at the session's consumed list cost, meaning its spend so far at public list rates. Once that total reaches the cap, every thread in the session pauses ahead of its next request.